Whether other paths succeed is a useful clue when Anthropic's Compliance API returns a bare 404 `Not found`. With a correct header and key, a failure confined to one path means that the path should be checked against the Compliance API reference. A missing or wrong key needs a different repair: make sure that it is a Console Admin API key starting with `sk-ant-admin01-` or a Compliance Access Key starting with `sk-ant-api01-`, and send it in the request header named `x-api-key`.